A network engineer maintains a strict outbound allowlist, and the Claude apps gateway is about to start assuming a role in another AWS account to reach Amazon Bedrock. She asks which host to open.

With `assume_role` on a Bedrock upstream (Claude Code v2.1.281 or later), the gateway calls the regional STS endpoint, `sts.<region>.amazonaws.com`, and its network must reach that host. For an upstream in `us-east-1`, that is `sts.us-east-1.amazonaws.com`.

If her team prefers the FIPS endpoint for STS, the setting is `AWS_USE_FIPS_ENDPOINT=true` in the gateway's environment, rather than `use_fips_endpoint` in an AWS config file. The variable doesn't move model requests, which reach Bedrock's FIPS endpoint through the upstream's `base_url` field.